**Claude Fable 5.1 versus Claude Fable 5, Claude Opus, and Claude Sonnet models**

Claude Fable 5.1 shows capability gains over Claude Fable 5 across effort levels, and the gains are largest at the higher settings. The bottom of the range matters too. At `low` effort, Claude Fable 5.1 is often competitive with Claude Opus and Claude Sonnet models on cost per task while scoring higher. Include that configuration in the comparison wherever you would otherwise run a smaller model at a higher effort level.